**Unclassified calls grew overnight. Did a connector break?**

*Since December 14, 2026, our Atlassian row in Claude Enterprise Analytics API connector usage has a much larger `unclassified_call_count`. Nobody changed the setup. We run Cowork in the cloud.*

A reporting change can explain it. Before that date, `unclassified_call_count` and `distinct_user_count` for each connector leave out most use in Cowork cloud sessions (those in Anthropic-managed environments, as opposed to the user's machine). On December 14, both numbers can go up with no change in what people do. Look at the neighboring fields too: `read_call_count` and `write_call_count` can drop, since some calls move into `unclassified_call_count`. The days before December 14 are not restated, so a total from before the date and a total from after it should not be compared.